**Loading the kernel module that Cowork needs for the current boot**

One command loads a missing kernel module until the machine next reboots, which is enough to meet that requirement in the current session:

```bash
sudo modprobe vhost_vsock
```

Restart the Claude desktop app on Linux (beta) after running it, since the app looks at its virtualization requirements only at launch. Keep in mind that the load covers this boot alone and doesn't carry over to the next one. The command answers a specific message from Cowork, the app's feature for longer agentic work: "Cowork requires the `vhost_vsock` kernel module".